Among the failure modes listed by the build-connector skill in Anthropic's Small Business plugin is silent failure. The term describes a connector, a link between Claude and one of the owner's tools, that stops working without saying so. According to the skill, the result is confidently wrong output. Its example is a morning brief that shows no open work orders, which the owner then believes.